A bike repair shop owner went through setup some time ago and returns to find that his saved profile says nothing about where he trades, what he invoices in or when his year closes. He does not want to sit through the whole interview again.

The smb-onboard skill in Anthropic's Small Business plugin has a rule for such return sessions. Some profiles were written before these fields existed, so their `## Business context` block has no Country, Currency or Financial year end line. The skill tells Claude to read the values from the accounting ledger if one is connected. Otherwise Claude asks the one locale question: "Which country is the business in, and what currency do you invoice in?"

Claude is then to update only those three fields. The instruction ends with "Do not re-interview.", so the shop owner's earlier answers about his team, headaches and tools stay as they are.